**I figured a multi-message moderation reply from Claude needs a true/false verdict for every single comment. Is that the shape to request?**

It isn't needed. A Boolean `violation` field suits prompts that assess one message. For batch content moderation with the Claude API, where many messages share one prompt, tell Claude to respond with only a JSON object that lists the messages containing violations:

```
Respond with ONLY a JSON object, using the format below:
{
  "violations": [
    {
      "id": <message id>,
      "categories": [list of violated categories],
      "explanation": <Explanation of why there's a violation>
    }
  ]
}
```

Each entry has three fields: `id` identifies the message by its position in the batch, `categories` names the unsafe categories it violates, and `explanation` says why. If you build this prompt in a Python f-string, double the braces (`{{` and `}}`) so they appear literally.